A senior operations specialist hears that her firm plans to bring in AI agents and asks her manager what her own day would look like afterward. She wants to know which tasks stay with people.

Anthropic's guide "The AI Investment Firm" states the outcome for middle-office operations directly: "The operations team works through the breaks that need judgment, while agents handle routine work like inbox triage and statement checks." Breaks are mismatches found when positions, trades and cash are reconciled.

The guide describes both routine jobs. For inbox triage, an agent sorts and routes requests, answers routine internal ones from systems of record, and escalates anything near its deadline. For statement checks, Claude compares broker and administrator statements against internal numbers and cites each discrepancy by page. The specialist's team would direct the agents' work.